**Code review: prompt construction for the Text Completions API and the Messages API (Python)**

The API behavior cited here is as described in the evaluation answers of the Claude Cookbook guide "Retrieval augmented generation" (July 2, 2024).

Submitted code for a Text Completions API prompt:

```python
system_text = "You answer questions about our product."
question = "How do I reset my settings?"
prompt = question + " " + system_text
```

*Comment 1, blocking.* This prompt has no "\n\nHuman:" turn and no "\n\nAssistant:" turn. The Text Completions API responds to a prompt without those turns with an API error.

*Comment 2, blocking.* The system prompt, meaning the standing instructions for Claude, sits in the wrong place. With Text Completions it is text inside the prompt, located ahead of the first "\n\nHuman:" turn. The corrected line is:

```python
prompt = system_text + "\n\nHuman: " + question + "\n\nAssistant:"
```

*Comment 3, for the Messages API version.* The Messages API handles the system prompt differently. It accepts the instructions through a dedicated `system` parameter in the request, so `system_text` moves out of the prompt string and into that field:

```python
system_field = {"system": system_text}
```

*Comment 4, optional.* If the prompt later asks Claude to reason before replying, XML tags can organize it. Tags like `<thinking>` and `<answer>` pair with chain of thought reasoning to produce structured, high-performance prompts:

```python
question += " Reason inside <thinking> tags, then reply inside <answer> tags."
```

That line has to run before `prompt` is assembled.